# Timeline: two ways to rotate the same signing key

A team runs a SPIRE OIDC discovery provider as its issuer for Workload Identity Federation, the Claude Platform feature that exchanges a signed JWT for a short-lived Anthropic token. The issuer is registered in `discovery` mode, so Anthropic fetches its JWKS (the published public keys) and caches it. `explicit_url` mode caches in the same way. The clock times below are illustrative.

**Rotation without lead time**

- 10:00. The new key is published and signing switches to it at once.
- 10:00 to 10:01. Exchanges of newly signed tokens can fail with a signature error, for up to 1 minute, while the cache refreshes.

**Rotation with lead time**

- 09:45 or earlier. The new key joins the old one in the JWKS, at least 15 minutes before first use.
- 10:00. Signing switches to the new key, and the failure window is avoided.
- Later. The old key leaves the JWKS only after the tokens it signed have expired.

Managed identity providers typically follow the second schedule on their own. Teams that operate the issuer, as here or with self-managed Kubernetes or an Okta custom authorization server with a configured rotation schedule, should confirm that their policy does.

**If failures continue,** check the key source for your mode. For `discovery`, fetch `<jwks.discovery_base or issuer_url>/.well-known/openid-configuration` over public HTTPS on port 443 and confirm that `jwks_uri` resolves. For `explicit_url`, fetch the JWKS URL directly. For `inline`, ask whether the signing key has rotated since the keys were registered.

Waiting does not help in `inline` mode, where the keys are supplied as `{ "type": "inline", "keys": [...] }`. Nothing refreshes automatically, and every exchange fails signature verification until someone updates the issuer configuration with the new JWKS.